# How Claude Code chooses a subagent's model

A subagent in Claude Code is a specialized assistant that handles a delegated task in its own context window. A subagent you define runs, by default, on whatever model the conversation that starts it is using. To pick a model yourself, add a `model` field to the subagent's definition. Three kinds of value are valid:

- **A model alias:** `sonnet`, `opus`, `haiku`, or `fable`.
- **A full model ID:** any value the `--model` flag accepts, for example `claude-opus-5-5` or `claude-sonnet-5`.
- **`inherit`:** the main conversation's model. For a nested subagent, meaning one spawned by another subagent, it means the spawning subagent's model.

Several places can name a model at once. Claude Code takes the first one that is set, in this order:

1. The per-invocation `model` parameter, which Claude can pass at the moment it starts the subagent.
2. The definition's `model` field, where `inherit` counts as a setting.
3. The `CLAUDE_CODE_SUBAGENT_MODEL` environment variable.
4. The main conversation's model, or the spawning subagent's model when the subagent is nested.

The top position has narrower rules than the definition field. On an Agent tool call, the `model` parameter accepts only an alias; a full model ID or `inherit` is not valid there. An alias that Claude passes stays with the subagent when it resumes or receives a follow-up message.

An installed mod can also take part. When a mod sets a model in its `agent.spawn` hook, Claude Code uses the mod's choice in place of the per-invocation parameter.